**A colleague says that reading response headers from the Claude API means bypassing the C# SDK and writing our own HTTP call. True?**

No, the Anthropic C# SDK exposes them itself. Its regular methods deserialize responses into C# classes, but putting `WithRawResponse` in front of an HTTP method call gives you the status code, the headers and the raw body. The prefix works for any HTTP method call, on a client or on a service.

```csharp
using Anthropic;
using Anthropic.Models.Messages;

AnthropicClient client = new();

MessageCreateParams parameters = new()
{
    MaxTokens = 1024,
    Messages = [new UserMessageParam { Content = "Hello, Claude" }],
    Model = Model.ClaudeOpus5_6,
};

var response = await client.WithRawResponse.Messages.Create(parameters);
var statusCode = response.StatusCode;
var headers = response.Headers;
```

When you want the underlying `HttpResponseMessage` object, read the response's `RawMessage` property.